The Parameter Fixation Strategy, part of the scientific-problem-selection skill in Anthropic's Bio-Research plugin, rests on one core principle: "Fix one parameter; let the others float." A parameter is a choice that defines a research project, such as its system or method, and a floating parameter is one that could still change. The skill reasons that too many fixed parameters make a project brittle, that too few cause paralysis, and that constraints engender creativity.